**How `axt-verify` treats changed and duplicated events**

`axt-verify` compares what it is served with what it recorded on earlier checks of the Access Transparency transparency log (beta). Within the run's window, an event whose leaf bytes differ, whose index has moved, or whose index has vanished produces exit status `1`. Duplicates end the same way. Inside one run or one `events FILE` input, an activity `id` may not appear at two different indices, and it may not appear twice at a single index with different content.